**Why a permission callback misses some tool calls (Python Agent SDK)**

A custom permission handler in the Python Agent SDK sees only the tool calls that would otherwise end in a prompt. When `allowed_tools`, an allow rule or the `permission_mode` has already approved a call, the handler is skipped, so tools it should gate must stay out of `allowed_tools`. One limit applies to allow rules: they grant no advance approval for actions that no mode auto-approves. The handler is registered through the `can_use_tool` option of `ClaudeAgentOptions` (type `CanUseTool`, default `None`).

```python
from claude_agent_sdk import ClaudeAgentOptions
from claude_agent_sdk.types import PermissionResultAllow


async def log_and_allow(tool_name, input_data, context):
    print(tool_name)
    return PermissionResultAllow(updated_input=input_data)


options = ClaudeAgentOptions(can_use_tool=log_and_allow)
```